**Q: What do people actually gain if we switch the Claude in Chrome side panel over to Cowork?**

When the side panel of the Claude in Chrome browser extension runs as a Claude Cowork session, users get three things. Their side panel sessions are saved to their history. Those sessions move with them across surfaces. And the sessions support their skills, plugins and connectors. On Enterprise plans, this happens only once the Cowork side panel is enabled for the organization, and until then users see the classic side panel. On Pro, Max, Ultra and Team plans, the side panel already runs as a Cowork session.